**`"failed"` after reconnection attempts in the Claude Agent SDK**

`"failed"` is the status a remote MCP (Model Context Protocol) server reports in the Agent SDK once five reconnection attempts have failed. If the server needs authorizing again, it reports `"needs-auth"` instead. For HTTP and SSE servers, `"failed"` isn't always final. Claude Code keeps retrying in the background after a transient error, so such a server can return to `"connected"` with no call from the application.